# Two colleagues discuss a planned Console change

**Admin:** Tomorrow I'm turning off **Allow access to the MCP connector** on the Capabilities page of the Claude Console. It has been on until now, which is the default.

**Developer:** That's the beta feature that connects the Messages API to remote Model Context Protocol servers through `mcp_servers`. Is the change instant?

**Admin:** It can take up to an hour. We're on the Claude API, one of only three platforms with the setting; the others are Claude Platform on AWS and Claude Models on Google Cloud (Anthropic managed).

**Developer:** What breaks?

**Admin:** Messages API calls that send `mcp_servers` fail with `organization_mcp_servers_disabled`. In a message batch, each such request gets an `errored` result. Claude Managed Agents sessions lose the use of MCP servers.

**Developer:** My Python service starts a local stdio server and holds the session itself.

**Admin:** Then it keeps working. An MCP client that you run yourself is outside the setting's reach, so the SDK's client-side MCP helpers remain an option. How does yours look?

**Developer:** I wrap each listed tool with `async_mcp_tool` and give them to the tool runner, which executes tools automatically:

```python
from anthropic import AsyncAnthropic
from anthropic.lib.tools.mcp import async_mcp_tool
from mcp import ClientSession
from mcp.client.stdio import StdioServerParameters, stdio_client

client = AsyncAnthropic()


async def ask(question: str):
    params = StdioServerParameters(command="mcp-server")
    async with stdio_client(params) as (read, write):
        async with ClientSession(read, write) as mcp_client:
            await mcp_client.initialize()
            tools_result = await mcp_client.list_tools()
            runner = client.beta.messages.tool_runner(
                model="claude-opus-5-6",
                max_tokens=1024,
                messages=[{"role": "user", "content": question}],
                tools=[async_mcp_tool(tool, mcp_client) for tool in tools_result.tools],
            )
            return await runner.until_done()
```

**Admin:** There's no `mcp_servers` in that request, and teams that lose the connector can follow the same pattern.